An existing callable with three parameters must be rewritten before it serves as middleware in the Anthropic PHP SDK if its third parameter has a purpose of its own, because the SDK puts a value there on every call. That value holds the client's options merged with the call's options, `fallbackState` being one you might read. Do not modify it: every middleware and every retry of the request sees the same instance. Its class is `Anthropic\RequestOptions`, and the optional declaration looks like this:

```php
public function handle(
    RequestInterface $request,
    \Closure $next,
    ?RequestOptions $options = null,
): ResponseInterface {
    // read $options only
    return $next($request);
}
```